Effort is a listed topic in ten of Anthropic's eleven model-specific prompting guides, under four labels:

- **Effort calibration:** Claude Fable 5.2, Claude Sonnet 5.5, Claude Opus 5.5.
- **Effort levels:** Claude Fable 5.1, Claude Fable 5, Claude Haiku 5.5.
- **Effort:** Claude Sonnet 5.6, Claude Opus 5.6.
- **Effort and thinking-depth calibration:** Claude Sonnet 5, Claude Opus 4.8.

The topics listed for the Claude Opus 5 guide do not include it.